A stand-up comedy writing aid wants a live preview while Claude drafts a set into a file. Its developer assumes that showing text early means also writing the code that rebuilds the finished arguments.

Those are separate jobs in Claude API streaming. Code can respond to every fragment on arrival while an SDK accumulator helper, where one is used, assembles the whole input. With the Anthropic Python SDK, `claude-opus-5-6` and fine-grained tool streaming:

```python
import anthropic

client = anthropic.Anthropic()

with client.messages.stream(
    max_tokens=65536,
    model="claude-opus-5-6",
    tools=[{
        "name": "save_set",
        "description": "Save a comedy set",
        "eager_input_streaming": True,
        "input_schema": {
            "type": "object",
            "properties": {"text": {"type": "string"}},
            "required": ["text"],
        },
    }],
    messages=[{"role": "user", "content": "Write and save a set about airports."}],
) as stream:
    for event in stream:
        if event.type == "input_json":
            print(event.partial_json, end="", flush=True)
    final_message = stream.get_final_message()

for block in final_message.content:
    if block.type == "tool_use":
        print(block.input)
```

The loop only displays fragments, and the final message supplies the assembled input. Because `eager_input_streaming` skips validation, the streamed JSON can be partial or invalid.